**Moving an organization off the earlier Claude in Slack**

The move from the earlier Claude in Slack happens when a Primary Owner or Owner opts the organization in. Those two roles are also the only ones able to configure what Claude can access and which channels it works in, so a person with the Admin role needs one of them to handle setup. The experience that the organization moves to is Claude Tag, available in Slack as a beta on Team and Enterprise plans.